**Decision guide: preparing a Claude Managed Agents session**

Anthropic described these Claude Managed Agents options on August 7, 2026. Each question below leads to one choice that a developer makes when setting up a session through the API.

**Will the session be left running?** If so, give it a budget. A budget is a hard cap, counted at list rates, on how much the session spends. The amount is expressed in cents, which makes "500" a cap of $5. Plan for the outcome at the cap: the session pauses, and no new model requests start once the budget is reached.

**How will a budget pause be recognized?** Check the stop reason. A session that has hit its cap reports `budget_reached`.

**Should inference run in a chosen location?** The `inference_geo` setting picks where inference runs. It is available at two levels, so decide which one fits. Set it per agent to make the choice part of the agent, or set it per session to make the choice for one session.

**Does the work rely on skills kept in a repository?** Place them in the repository's `.claude/skills` folder and mount the repository. Any skills in that folder are discovered at session start, so they need to be in place before the session begins.

As an example, a developer could mount a repository that has skills in `.claude/skills`, choose `inference_geo` for that one session and set a budget. The skills are found when the session starts, inference runs in the selected location, and the session pauses with `budget_reached` if its spend at list rates reaches the cap.